Owen's admin dashboard at a nonprofit shows a blank row title after he registers a new receiver for Claude API organization events. His code falls back to the URL only when the label is null, and the fallback never runs.

He created the organization webhook endpoint with `POST /v1/organizations/webhooks` and sent only the required `enabled_events` and `url`. The optional `name` (a short label) and `description` (notes about the endpoint) were left out. In the returned `BetaNewOrganizationWebhookEndpoint` object, `name` and `description` are empty strings when none were given at creation. Owen should test for `""` in his fallback, or pass a label such as `"name": "Enforcement actions"` when he creates the endpoint.

The operation is in beta, needs `anthropic-beta: webhooks-2026-10-07`, works once Anthropic turns it on for the organization, and is unavailable with HIPAA readiness enabled.